**Glossary: Terms from Anthropic's Case Study of Kodif**

Kodif is a small software company, located in Europe, that automates customer support with Claude in Amazon Bedrock. The entries below explain terms as they apply to Kodif.

**Automation rate.** This is the share of a client's support tickets that Kodif's platform automates. Anthropic's case study reports 90% for Trust Wallet's crypto support and 75% for Halo Collar. Its headline range across diverse client implementations is 65-75%.

**Brand voice.** This refers to the consistent way in which a company communicates with its customers. Beyond accuracy, Claude's ability to understand and maintain brand voice set it apart in Kodif's assessment.

**Customizable persona.** A persona is the means by which brand voice is maintained. Companies using Kodif provide detailed brand instructions to ensure consistent communication.

**Preset.** A preset is a simple label for tone, such as "friendly" or "supportive." Kodif's clients can use detailed instructions instead of relying on labels like these.

**Prompt improvement.** These Claude capabilities help optimize and refine prompts automatically. Kodif's engineers particularly valued them, and the engineering team noted that Claude can even recommend improvements to prompts.

**Claude 3.5 Sonnet.** This is the only Claude version that the case study names. Kodif's co-founder and CEO, Chyngyz Dzhumanazarov, said it delivers the best accuracy. The case study's remarks on personas and prompt improvement refer to Claude without giving a version.